**Q: My habit is to timestamp outputs, so my Claude eval page script writes a fresh HTML file whenever a step ends. Fine for hillclimbs too?**

Change that habit here. A hand-written eval or hillclimb page is a single file that gets rebuilt in place each time a step or round finishes, so the script overwrites the same name instead of adding a new file per step. The build time printed at the top of the page shows when it was last rebuilt.

If a rebuild includes a round that is still running, label that round `N/M cases`. A round with 18 of its 60 cases done reads `18/60 cases`.